**`${CLAUDE_PROJECT_DIR}` and `cwd` in Claude Code hooks after entering a worktree**

`${CLAUDE_PROJECT_DIR}` in Claude Code hooks doesn't follow Claude into a git worktree. It keeps pointing at the directory where the session started, so this hook command still runs the script in that directory:

```bash
${CLAUDE_PROJECT_DIR}/.claude/hooks/check-style.sh
```

The `cwd` field in the hook's input JSON does follow Claude. After Claude enters a worktree, `cwd` is the worktree root, and it moves again when Claude runs `cd`. Read `cwd` whenever a hook needs the worktree path.